**Which numbers to compare after a history-edit repair**

Two figures show whether conversations on Claude Fable 5.1 or another preserved-thinking model now keep their reasoning on the Claude API: what share of them break, and at which turn the first break falls. Both are compared with the last state that was kept, using the same set of test conversations. They are collected second, once `prefix_diff.py` shows no edits left on the request pair that first broke. An existing quality eval is also repeated if the change is a kind that affects behavior. The tool that yields the two figures is the replay probe.